**Q: I'm tired of typing "keep going" every time Claude Code stops halfway through a big job. Is there a way to tell it what "finished" looks like and let it run?**

Yes, that is what the `/goal` command in Claude Code does. You give it a completion condition, and Claude works toward that condition without needing a prompt from you at each step. When a turn ends, a model checks whether the condition now holds. If it judges that the condition is not yet met, control doesn't come back to you: Claude begins another turn on its own. For example:

```text
/goal all tests in test/auth pass and the lint step is clean
```